A museum's visitor services manager asks how weekend attendance compares with weekdays. She has not said which records to use, which months to cover, or whether she wants a single figure or a chart.

Those open points are what the first step of the `/analyze` skill, part of Anthropic's Data Analyst plugin, tells Claude to work out. The step is called "Understand the Question." Besides the complexity level (quick answer, full analysis or formal report), Claude is told to determine two things:

- **Data requirements**: which tables, metrics, dimensions and time ranges are needed.
- **Output format**: a number, table, chart, narrative or combination.

This comes before the step that gathers data. The manager can help it along, since the skill's tips advise being specific about time ranges, segments or metrics when possible and mentioning table names if she knows them.